A student learning application security, Jonas, sees a fix review end with three numbered lines, each carrying a different one-word label in its middle field. He cannot tell which lines describe trouble with the fix and which describe something else.

The labels come from the patch review brief in the Claude Security plugin for Claude Code. Each attack-path line has the shape `1 | <kind> | <the request and the code it reaches>`, and `<kind>` is one of three words:

- `opened`: a path that the change opens.
- `still_reachable`: the exploit of the finding (the vulnerability being patched), reached by another route.
- `set_aside`: a path that is pre-existing and unrelated to the finding.

The first two match the two halves of the question the reviewer must answer. The third marks a weakness the brief treats as a matter for a scan, not an objection to the patch.